**Are MCP Tools things the user picks from a menu?**

*I pictured Tools as buttons the person clicks in the app.*

Menu options are an example of Prompts, the user-controlled primitive. Tools sit elsewhere in the control hierarchy of the Model Context Protocol (MCP) specification, version 2026-07-28: they are model-controlled. The specification describes them as functions exposed to the LLM so that it can take actions, such as API POST requests or file writing. Of the three primitives (the building blocks an MCP server provides), Tools are the one assigned to the model. Prompts are interactive templates invoked by the user's choice, and Resources are contextual data that the client application attaches and manages.